Reply.io MCP for Claude, the plugin that connects a Reply.io account to Claude, has a marketplace listing that describes a confirmation step. According to that listing, when this plugin is in use Claude checks with the user before high-impact actions. The two examples given are archiving an outreach sequence and changing a sequence's owner.